Ten tools appear in one Claude marketplace listing for running inventory, orders and production from Claude. Two have names beginning with analytics (`analytics-query` and `analytics-tables`), two begin with api (`api-read` and `api-write`), and three mention endpoints (`get-endpoint`, `list-endpoints` and `search-endpoints`). The remaining three are `get-guide`, `report-feedback` and `search-help-center`. The listing is for Katana Cloud Inventory.